**An identity provider isn't an MCP server, so it can stay out of the egress policy's `mcpServers` list, right? This is the Helm chart for a Claude Enterprise MCP tunnel.**

Despite the name, it belongs there. When the chart's egress policy is on and you route the OAuth authorization server through the tunnel, `networkPolicy.egress.mcpServers` has to include that server. This is a top-level chart value, separate from the proxy settings under `gateway.config`.

Look at the list before you edit it. While it's empty, a default rule allows all pods in the release's namespace, and the first entry ends that rule. So if the authorization server would be the first entry, add your other servers in the same change.